A customer-managed key on Claude Platform (the Claude API, set up in the Claude Console) has to remain usable for its workspace to serve traffic, including in a workspace on Enterprise Frontier Safeguards (beta). If the key is revoked or disabled after it has taken effect, requests can keep succeeding for up to an hour. After that window, requests to the workspace fail.